**Modeling session state around a refresh error**

An application built on Sign in with Claude, a beta feature whose behavior can change, can describe each linked user with two states: signed in and signed out. The link itself is a sign-in connection, which Anthropic creates when the user approves offline access, the permission that lets the app keep its access.

No message from Anthropic moves a user between those states. When a connection ends, the app isn't told, so the transition has to be driven by the refresh result. An `invalid_grant` error on a refresh is the trigger, and the app marks the user signed out when it appears.

The route back is a new sign-in with offline access. A sign-in without offline access makes no connection, so the request has to include it. Who initiates the sign-in depends on where tokens live. A sign-in with offline access ends the user's earlier tokens, including those on other devices, so an app that keeps tokens on each device waits for the user to start it.

This Python function belongs to the app, and its names and return values are the app's own:

```python
def after_refresh_error(error, tokens_on_each_device):
    if error != "invalid_grant":
        return "handle_other_sign_in_error"
    if tokens_on_each_device:
        return "signed_out_wait_for_user"
    return "signed_out_send_to_sign_in"
```

Both `invalid_grant` branches leave the user signed out, and both end in an offline-access sign-in. They differ only in whether the app sends the user there directly or shows a sign-in option and waits. Once the new sign-in completes, the app stores only the newest refresh token.